Skills built by early adopters and by internal teams showed five recurring designs: running steps in a fixed order (sequential workflow orchestration), working across several connected services (multi-MCP coordination), improving output over repeated passes (iterative refinement), picking a tool by situation (context-aware tool selection), and adding specialized knowledge (domain-specific intelligence). Anthropic describes them as "common approaches we've seen work well, not prescriptive templates." The five are collected in "Patterns and troubleshooting", Chapter 06 of "The Complete Guide to Building Skills for Claude".